User complaints, security concerns, a violation of the terms, or a change to Anthropic's Software Directory Policy can each lead Anthropic to pull an MCP server, plugin, app, or Skill folder from some or all of its directories. That list is not exhaustive, since any reason suffices and removal or refusal to display can happen at any time, with no liability to the developer. Submission does not guarantee a listing in the first place either. These rules appear in the Anthropic Software Directory Terms.